**Q: If I hit an undocumented Claude API path from PHP, do I lose auth and retries and have to rebuild them by hand?**

You keep them. The Anthropic PHP SDK's `$client->request(...)` method sends a request to an undocumented endpoint while retaining the client's authentication, retries and other features. It takes named arguments: `method` for the HTTP verb, `path` for the endpoint, and three arrays, `query`, `headers` and `body`.

```php
$client = new Client();

$response = $client->request(
    method: 'post',
    path: '/undocumented/endpoint',
    query: ['dog' => 'woof'],
    headers: ['useful-header' => 'interesting-value'],
    body: ['hello' => 'world']
);
```

Swap in your own path and values; the call goes through the same `Client` you use for everything else.